IHME GBD is presented in its Claude marketplace listing as "a fast, conversational front-end for exploring GBD data," where GBD stands for the Global Burden of Disease study from the Institute for Health Metrics and Evaluation (IHME). The listing also places the connector relative to IHME's own tools: it is meant to complement GBD Compare and the Results Tool rather than replace them.